**One file in my Agent Skill gets opened constantly and another never does**

*I split my Skill into several reference files because I figured anything detailed should stay out of the main file. Now Claude keeps going back to one of them and hasn't touched another at all. Did I split it wrong?*

Possibly, and the usage pattern shows where. Detail doesn't always belong outside `SKILL.md`, the main instruction file of an Agent Skill. If Claude reads the same bundled file repeatedly, consider moving that content into `SKILL.md` itself.

The untouched file has two possible explanations. It might be unnecessary, or the main instructions might signal it poorly, so that Claude has no cue to open it. Check how `SKILL.md` mentions the file before you decide which case applies.